A customer-support triage tool has a "continue" button for agent runs that paused on their spending limit. The button adds one cent to the old limit as a nudge, and it often fails with a 400: `budget.max_list_cost must be greater than the session's consumed list cost`.

The rule comes from Claude Managed Agents session budgets, which cap a session's list cost (consumption priced at public rates). When the cap is changed, the new value can be higher or lower than the old cap, but it must be strictly greater than what the session has already consumed. The request that crosses the cap completes, so consumed cost usually sits a fraction past the old cap by the time the session pauses. Old cap plus one cent may still be too low.

The button should read the session's reported `usage.list_cost`, add the extra allowance to that figure, and submit the result as the new `max_list_cost`.